The `/memory` command in Claude Code opens your CLAUDE.md files, the files Claude Code includes as context in future conversations, so that you can edit them yourself. It is one of two ways to add a note after the file exists. The other is to ask Claude to make the addition with a prompt such as:

```
Add "Always use descriptive variable names" to CLAUDE.md
```